Charges for Claude Platform on AWS reach the customer through AWS Marketplace, with AWS as the invoicing party and Anthropic as the operator of the service. For a team coming from Amazon Bedrock, the billing channel changes from a native AWS service to the marketplace. Reading the pricing for this platform involves one term in particular, since that pricing includes rates for the Claude Consumption Unit.